**I heard that in the clinical-note-extract eval, the rules made no difference on the made-up-identifier tests because the scores were already perfect. True?**

True. In the eval reported in the README of clinical-note-extract, a skill in Anthropic's experimental Claude for Healthcare plugin, identifier_fabrication scored 2/2 both with and without the rules. It was one of nine traps, or tested extraction pitfalls, marked "already handled" with full scores in both conditions. The others were causal_inversion, hypothetical, historical, uncitable, required_fabrication, partial_date, unit_confusion and redaction.

The README concludes that "the bare model already won't fabricate identifiers, dates, or required fields." It does not name the model version tested. The evidence is also small: a single run with N=1 per trap for most rows, with ±1 variance expected across runs.